**Tool Reference: The Lusha Plugin for Claude**

The Lusha plugin in the Claude marketplace, which finds and enriches B2B contacts and companies, lists 24 tools. They can be sorted into four groups.

**Search and prospecting (11 tools)**

```
contacts_search
companies_search
prospecting_contact_search
prospecting_contact_enrich
prospecting_contact_filters
prospecting_company_search
prospecting_company_enrich
prospecting_company_filters
decision_makers_search
lookalike_companies
lookalike_contacts
```

The prospecting names come in matching sets, with a search, an enrich and a filters tool for contacts and the same three for companies. The last three names echo two capabilities in Lusha's listing. Account research maps the decision makers and the buying committee at target accounts. Lookalike prospecting finds companies and contacts that resemble customers the user has already won.

**Signals (6 tools)**

```
signals_contacts_get
signals_contacts_search
signals_contact_filters
signals_companies_get
signals_companies_search
signals_company_filters
```

The spelling varies within this group. The get and search tools use plural nouns (`contacts`, `companies`), while the filters tools use singular nouns (`contact`, `company`).

**Recommendations (4 tools)**

```
recommendations_companies
recommendations_companies_filters
recommendations_contacts
recommendations_contacts_filters
```

Here the filters tools keep the plural, as in `recommendations_contacts_filters`, unlike their counterparts among the signal tools.

**Remaining tools (3 tools)**

```
website_visits_search
account_usage
purchase_options
```

Adding the groups together, 11 search and prospecting tools, 6 signal tools, 4 recommendation tools and 3 others make up the 24 that Lusha lists for Claude.